**Claude Code won't start and only says my helper hit its time limit. Where did my error messages go?**

What Claude Code prints after a failed `policyHelper` startup run depends on how it failed. After a non-zero exit, the reason includes the helper's stderr, or its stdout if stderr is empty. After a timeout, the reason names the `timeoutMs` limit and carries none of the helper's output, which is the case you're seeing.

To get more detail, start Claude Code with `--debug`. With that flag it writes the helper's stderr from every run to the debug log. Sending diagnostics to stderr also keeps stdout clean, which matters because stdout has to be a single JSON object.